**Can someone lay out all my choices for setting up the Anthropic Java SDK client? I'd like to compare before picking one.**

There are three. The first reads system properties or environment variables, the second sets the API key in code, and the third combines both approaches on one builder.

```java
// 1. System properties or environment variables
AnthropicClient fromEnvironment = AnthropicOkHttpClient.fromEnv();

// 2. Manual configuration
AnthropicClient manual = AnthropicOkHttpClient.builder()
    .apiKey("my-anthropic-api-key")
    .build();

// 3. Both together
AnthropicClient combined = AnthropicOkHttpClient.builder()
    .fromEnv()
    .apiKey("my-anthropic-api-key")
    .build();
```

Notice that `fromEnv()` appears in two places: as a static method that returns a finished client, and as a builder step that further settings can follow. A real application should pick one of these and create only one client. Whichever you choose, the client needs a credential, or the Claude API returns a 401 error.